**Is there a countdown somewhere showing when my remote sign-in runs out? I have a job that absolutely cannot be interrupted.**

No countdown exists. In an SSH session, where Claude Code runs on a remote machine that you reach from Claude Desktop, Desktop signs Claude Code in with your Claude account, and a task waits or stops when that sign-in expires. Desktop doesn't show how much time the sign-in has left, so you can't see how close a running task is to that point. For a task that must not stop, start a cloud session instead of an SSH session.